**Where should outbound traffic from my Claude Code self-hosted runners be allowed to go?**

Put the runner and session containers in a network segment or namespace with default-deny egress, meaning every outbound destination is blocked unless you list it. For Claude Code self-hosted environments (public beta on Team and Enterprise plans), the list has three parts: the hosts in Anthropic's network requirements table, such as `api.anthropic.com`, your git host, and the particular internal services your sessions have to reach.

One setup changes this. If your runners sit behind a self-hosted Agent Proxy, don't use that list of allowed hosts; apply the runner egress rule for the Agent Proxy in its place.